**Q: I've read that the Claude API won't delete an identity-provider group as long as our directory is still connected. Is that right?**

Yes. In the Claude API's beta Organization endpoints, Delete RBAC Group removes an RBAC (role-based access control) Group by its ID:

```
DELETE /v1/organizations/rbac_groups/{rbac_group_id}
```

The exception is a group provisioned by an identity provider, which carries the source type `"scim"`. Such a group cannot be deleted via the API while a directory is connected. Note the wording of that condition: the delete restriction is tied to a connected directory. The rule for renaming is worded without it, since Update RBAC Group simply cannot modify `"scim"` groups via the API.